"Is this box ready?" asks the owner of a craft brewery, pointing at a freshly installed server that will front the keg-tracking MCP server her developer wrote.

For a Docker Compose deployment of MCP tunnels on Claude Platform (research preview, access by request), the developer checks three things on the host:

- **Software:** Docker and Docker Compose are installed. If he provisions by hand, without programmatic access, he also needs `openssl` 1.1.1 or later.
- **Outbound network:** the host can reach `api.anthropic.com` on 443 TCP and the tunnel edge on 7844, over both TCP and UDP.
- **MCP servers:** at least one is running and reachable from the host at the address that he will list under `routes` in the proxy configuration.

Port 7844 over UDP turns out to be closed on the brewery's router, so he opens it alongside TCP before deploying.